Claude Sonnet 5 has a base price of $2 per million input tokens and $10 per million output tokens, often written $2 / $10 per MTok. Output tokens therefore cost five times as much as input tokens. Requests sent through the Batch API receive a 50% discount that covers both input and output, which works out to $1 and $5 per million tokens for Claude Sonnet 5.